Comparing screens with a friend from another company, Olu notices a difference. Her list of plugins shows a scan result beside each item, while his shows a **Version** column in that spot. Olu is an Owner of a furniture retailer's Claude Team organization and wonders what he's missing.

A single switch accounts for it. In **Organization settings** on Claude Team and Enterprise plans, the table on the **Inventory** tab of **Plugins & skills**, or on the **Plugins** page, shows a **Security scan** column only when security scanning is on. That column gives the result of each item's security scan. With scanning off, the column is **Version** instead.

To get the results, Olu opens the **Policy** tab of **Plugins & skills** and turns on **Skill and plugin security scanning**. The inventory table then shows **Security scan** where **Version** was.